# Decision guide: what to hand Claude Code next

Claude Code is an agentic coding tool from Anthropic that executes development tasks on a codebase. Anthropic's article on transitioning to agentic coding advises growing its role in steps. Find the situation that matches yours.

**You have not tried it yet.** Setup is short: Anthropic says installation takes just minutes. Go to the project directory and start a session with this command:

```
claude
```

It will then analyze how the project is structured, pick out framework and language patterns, and get ready to work with your development environment.

**You want to keep your current workflow.** The article's FAQ says Claude Code fits existing workflows through terminal integration and can be brought in gradually. Testing or documentation are the suggested first tasks, with complete feature development coming afterward.

**You want to build confidence.** Choose a smaller job. Anthropic's examples are writing tests for code that has no coverage, refactoring one complex component, or adding error handling to an API endpoint.

**You have seen the small jobs done.** The next stage is more complex operations, including architectural improvements and cross-cutting refactors.

**You face a change that spans many files.** Consistency across large changes is a particular strength that Anthropic claims for Claude Code. For a data model refactor touching dozens of files, the article says it ensures four things: references all update correctly, type definitions align, database migrations deal with edge cases, and tests cover the new structure. Subtle issues that might escape a first review, yet cause production problems later, are caught by this systematic approach, according to Anthropic.